An engineering manager at a logistics company notices how much of her team's week goes to recurring chores: morning status updates, reviewing pull requests, recording design choices, handling outages and writing technical docs. She wants a ready-made starting point in Claude Cowork instead of having each engineer invent prompts from scratch.

The Engineering plugin for Claude Cowork fits this need. It is an add-on that ships with skills, such as `/standup`, and it streamlines engineering workflows: standups, code review, architecture decisions, incident response and technical documentation. It works with the team's existing tools or standalone, so she can add it whether or not those tools are connected. In organizations where an admin manages plugins, it may not be available to her yet.